A developer writing internal notes for a ski-resort concierge bot wants model details in YAML, and has been pasting JSON into an online converter to get them. The `ant` CLI on Claude Platform can print YAML directly through its global `--format` flag:

```bash
ant models retrieve --model-id claude-opus-5-6 --format yaml
```

```yaml
type: model
id: claude-opus-5-6
...
```

The flag takes seven values: `auto`, `json`, `jsonl`, `yaml`, `pretty`, `raw` and `explore`. Both `auto` and `json` produce indented JSON. The name `pretty` can mislead, since it doesn't mean tidy JSON. It frames the response in a box meant for human eyes, and what it prints isn't JSON at all. For output that a JSON parser will read next, the developer should pick `json` and leave `pretty` for reading on screen.